Comments can mislead, go out of date, or stop matching the code they describe. A developer who has just added documentation, is about to finalize a pull request with comment changes, or is going through existing comments can have these problems checked, along with documentation completeness, comment rot and technical debt. In the PR Review Toolkit plugin from Anthropic's `claude-plugins-official` repository, the agent for this work, with its focus on comment accuracy and maintainability, is `comment-analyzer`.